The files for Elena's incident write-up are scattered: the template sits in her documents, the chat export in downloads, and the ticket spreadsheet on her desktop. She manages customer support for a booking platform and wants the finished draft saved next to its inputs.

Claude Cowork solves this with a working folder. Elena drags three files into one folder, for example `Support / Incidents / INC-4417`:

```
customer-postmortem-template.md
tickets-2026-04-24.csv
war-room-export.txt
```

These are her customer-postmortem template, the ticket CSV and an export of the war-room channel where the team handled the incident. She then gives Claude access to that folder in the Claude desktop app. Claude takes the template from the folder and saves its draft in the same place. Creating a project from the folder keeps the template attached.